You uploaded a file that your rules should deny, enforcement is supposed to be active, and the file was accepted. In Inference hooks for Claude Enterprise, where file checks are in beta, six things deserve a look. One lives on the AI security server: its rules. The other five are **Enforce verdicts** (the main control), **Mode**, the rollout share in **Requests inspected (%)**, **Who is inspected**, and **Recent errors**.